**Q: Typical tasks finish fine, but the occasional one runs far too long. How do I bound the slowest cases in a Claude API agent?**

Put limits at more than one level. Cap the agent loop as a whole with both a timeout and a turn cap, which is a maximum number of turns. Cap each individual call with `max_tokens`. Then give the model something to work within: either a task budget or the elapsed time. These levers target the worst case, meaning your longest tasks, and the limits are enforced by your code or the API. As with any latency change, rerun your eval afterward to check that accuracy still clears your quality bar.